A two-person bakery keeps promising itself a post every day and keeps giving up by Wednesday. The owner wants a plan for the week that fits the hours she really has.

The Saypage plugin for Claude has a skill named `content-calendar` that plans the user's Instagram week. According to the plugin's marketplace listing, the plan covers how many posts the user can really make, along with the format and subject of each. It also sets the call to action, meaning what the post asks viewers to do, and the Saypage page or automation behind that call to action. Daily stories are part of the plan too. For the bakery, the result would be a realistic post count, a format and topic for every post, each ask linked to something like a Saypage menu page, and stories for each day.